**Q: Quick curl for updating a Claude telemetry destination?**

This calls the Claude API's beta Update a Telemetry Destination endpoint, which changes an organization's OpenTelemetry export target:

```bash
curl https://api.anthropic.com/v1/organizations/telemetry_destinations/$DESTINATION_ID \
    -H 'Content-Type: application/json' \
    -H 'anthropic-version: 2026-10-21' \
    -H "Authorization: Bearer $ANTHROPIC_API_KEY" \
    -d '{"display_name": "Production collector"}'
```

The `-d` option posts the JSON body, which must contain at least one field, so an empty `{}` needs filling in. Set `DESTINATION_ID` to the destination's `tdst_...` ID and `ANTHROPIC_API_KEY` to your key, which goes in the `Authorization: Bearer` header. The `anthropic-version` and `anthropic-beta` headers are both optional for this endpoint; the command above sends `anthropic-version: 2026-10-21` and leaves `anthropic-beta` out.